The Usage and Cost API (legacy) offers just its usage endpoint on Claude Models on Google Cloud (Anthropic managed). Its neighbors in reporting and control are the Usage and Cost Analytics API, which is in beta, and the Rate Limits API, which serves for reading limits. Spend limits for the organization and for workspaces are available in the Claude Console. User profiles are available too, for attributing activity to end customers.